**Does `workflow_run.status_running` mean something is actually executing?**

*I show a spinner for each open workflow run in Managed Agents. Can I tell idle runs from busy ones?*

Partly. In Claude Managed Agents (beta), when you list a session's events to find open dynamic workflow runs (multi-thread jobs the agent starts), you filter `types[]` on `workflow_run.created` and `workflow_run.status_ended`. Add `workflow_run.status_running` and `workflow_run.status_idle` to that filter. For each open run, the newest status event says whether it is running or idle, once the run has such an event.

Don't read too much into "running", though. `workflow_run.status_running` does not tell you that a thread is at work at that moment. Also, a run that was paused after an interrupt might still show as running, so your spinner can be on for a paused run.